The author of a chess-commentary bot on Compute Engine decodes the bot's Google identity token, hoping to find a readable path such as a project name followed by an account name. The plan is to trust everything under that path. The token's subject turns out to be a bare number like `104892101234567890123`.

That number is the `sub` claim, the service account's opaque numeric unique ID, and it has no stable prefix. In Workload Identity Federation (WIF), a federation rule decides which Google-signed tokens can be exchanged for a Claude API access token. The rule field `subject_prefix` matches on the start of the subject, so it should never be used for Google tokens.

The developer puts the whole ID in `claims.sub` for an exact match. This command prints it:

```bash
gcloud iam service-accounts describe inference-worker@my-project.iam.gserviceaccount.com --format='value(uniqueId)'
```

The rule should also pin `claims.email` to the account's address.